**Choosing which hosts Claude Desktop's tools can reach**

An agency that wants to limit outbound network access in Claude Desktop on Claude for Government writes a list of permitted destinations. It can name single hosts exactly, cover a group of hosts with a wildcard pattern like `*.example.com`, or open all outbound traffic by entering `*`. Administrators maintain this egress allowlist on the Config page, in the setting called **Allowed network hosts**.